Farid is writing a runbook for a meal-delivery company whose agents run through Google Cloud. One step tells operators to label a session after the order it concerns, and he wants a single command that they can paste without editing anything but variables.

The fitting operation is Managed Agents Update Session (beta), which changes the human-readable `title`. On Google Cloud (Anthropic managed), the full command is:

```bash
curl https://claude.googleapis.com/v1/projects/$ANTHROPIC_GOOGLE_CLOUD_PROJECT/locations/global/workspaces/$ANTHROPIC_GOOGLE_CLOUD_WORKSPACE_ID/invoke/v1/sessions/$SESSION_ID \
    -H 'Content-Type: application/json' \
    -H 'anthropic-version: 2026-10-21' \
    -H 'anthropic-beta: managed-agents-2026-04-01' \
    -H "Authorization: Bearer $(gcloud auth application-default print-access-token)" \
    -d '{"title": "Order #1234 inquiry"}'
```

Operators set three variables, all used in the URL: the project, the workspace ID and the session ID. The `gcloud` subcommand supplies a Google access token from application default credentials. A title must be 1 to 500 characters long, and a successful call returns the session object.